Lena, a graduate student building a data-labelling prototype, wants to find out what a single human review would cost. She has no budget approved yet and does not want to sign up for anything or risk an accidental charge while exploring.

Countersignatory, the Claude marketplace plugin through which software buys a human's approval, verification or judgment, lets her check first. The `countersignatory_quote` tool prices a task, and it is free and read-only, so asking for a price costs nothing and creates no order. No account or key is needed to quote. The same holds for ordering: if Lena later decides to buy an answer, she does not need an account or key for that either.